Someone who keeps automations in an n8n instance and wants to build, test or look them up without leaving Claude has a marketplace entry for that purpose. Creating and testing automations is one part of what the entry offers; searching and managing resources such as projects, data tables and workflows is the other. The entry is named n8n, carries the line "Access and run your n8n workflows", and sits in the Claude marketplace at claude.com/marketplace/plugins/n8n.